**My MCP server runs entirely on my own laptop. Doesn't that count as local mode under our BAA?**

Running locally doesn't make it covered. In a Claude Enterprise organization with the HIPAA configuration applied, a local MCP server (one that a member configures on their own computer to connect Claude to other tools) is not covered under Anthropic's Business Associate Agreement (BAA). Keep protected health information (PHI) out of it. The trap is that these servers are available without any action from an Owner, unless managed settings or the Claude Desktop policy turn them off. Owners should tell members to keep PHI out of features like this one that are both available and uncovered.